**What has to be installed on Linux workstations for Code session sandboxing in Claude Desktop (Claude for Government)? And does it just refuse to run commands if something's missing?**

Install two packages on each workstation: `bubblewrap` and `socat`. The operating-system-level sandbox that Claude Desktop uses for shell commands in Code sessions requires both on Linux. Don't count on commands being refused when the requirement isn't met. If either package is absent, or the sandbox cannot start, shell commands can run outside the sandbox. That matches how they run on Windows, where Code sessions have no such sandbox and commands execute directly on the device under the permission mode the user selected.